**Q: When a sub-agent in Claude Desktop asks for `sonnet`, which of my gateway's models does it get? We serve several, and the user may have picked something else entirely.**

You can control this from the gateway. Each model object in your `/v1/models` response can carry the optional field `anthropic_family_tier`, which names the Claude tier the model serves, such as `sonnet` or `opus`. Claude Desktop on third-party (3P) and its sessions use the marked model whenever they need that tier, even when the user selected a different one. If several models share a tier, put `is_family_default: true` on the one to use. Both fields are ignored when the app skips `/v1/models` because all `inferenceModels` entries are full model IDs.